**Does connecting Link hand Claude Duet my whole card number?**

No. Claude isn't given your full credit card number (PAN) or your full bank account number. After you connect Link, Stripe's digital wallet, Claude Duet can see a limited set of details about your saved payment methods: the card type, the last four digits of the card or bank account, the nickname, and the expiration date. It can also see your shipping addresses. Purchases themselves are paid with a one-time card that works only for that purchase. Link is available in Claude Duet, a research preview for Pro and Max plans in the US with a US payment method.